A manufacturing team already reaches one internal server from Claude and now adds a second for maintenance logs, running their stack on Docker Compose. The new connector fails, and the proxy's logs show no trace of the attempt.

With an MCP tunnel in Claude Enterprise, that absence fits a naming mismatch, because a request for an unknown name doesn't reach the proxy. The subdomain in the connector URL must match a route, and it must do so in each install of the tunnel. A route present in one install and absent from another doesn't meet that rule.

Docker Compose adds a second requirement: the name must also be listed under `servers` in `config/tunnel-client.yaml`. The team compares the URL's subdomain with both places. If the URL has a typo, they correct the URL. If the name was never configured, they add the route.